With the organization-wide external sharing setting turned off, an organization admin can still make an exception for one Claude artifact and let it be shared by link with people outside the organization. The admin can also withdraw that exception. Granting and withdrawing are both logged in the Compliance API's activity feed (GET `/v1/compliance/activities`) under a single type, `claude_artifact_external_sharing_permission_updated`.